**Slash or at sign when calling Claude from a GitLab comment**

Typing `/claude` in a GitLab comment is the wrong way to request work from Claude Code for GitLab CI/CD (beta). If a comment was ignored, reread it and look at the character in front of the name. Then confirm that your mention trigger, the setup that starts a pipeline job in response to the comment, has been configured. With that trigger in place, the text that the comment needs to contain is `@claude`.